OpenID Connect Discovery 1.0 is the standard behind the discovery document for signing in with Claude, a Beta Service, while the sign-in flow and ID token conform to OpenID Connect Core 1.0. Two exceptions are known. The default signing algorithm for ID tokens is ES256, where OpenID Connect defaults to RS256. Also, your app has no way to require a new sign-in. Using pushed authorization requests, defined in RFC 9126, is optional.